**Compaction on demand is unavailable once a call goes async**

Compaction on demand, requested through the `compaction` parameter of the Claude Messages API, can't be combined with async tools. If `messages` holds a running result (`status: "running"`) or a late result (one sent afterward for the same call), setting `compaction` produces a 400 error. Waiting doesn't help, since the error persists after every call has ended. Compaction at a token threshold remains supported. It uses the `compact_20260112` edit, which is a different thing from the `compaction` parameter.